**Fifty reports, three unfinished**

Picture a batch of fifty report-writing requests sent to `claude-opus-5-6`, where three pause before Claude completes its turn. Nothing needs to be unpaused at the batch level, since a batch itself doesn't pause. Once it ends, those three turns can be carried on through a second batch. The feature that allows this per-request pause and later continuation in the Message Batches API is Resumable Messages, which is in beta and must be enabled on the request.